A path from first planning to measuring AI progress runs through six stages. It opens with "Lay the groundwork" and "Give AI the context and goals it needs," continues with "Build good habits for working with AI" and "Learn to work agentically," and closes with "Find the edge of Claude's evolving capabilities" and "Set benchmarks for the progress that matters to you." These six titles are the sections of Claude Academy's AI Fluency for Scientists (beta).